A developer at a small travel agency has built a chat assistant on Claude through Google Cloud's Vertex AI. It writes good itineraries, but when a customer asks what the weather is like at their destination today, the assistant has nothing current to draw on. Her workaround is pasting fresh data into the prompt by hand each morning.

Tool functions address this gap. They are Python functions that Claude can call when it needs additional data to help users. An AI application built with Claude often needs two things that tool functions supply: access to real-time information, and the ability to perform actions. She can write a Python function that fetches current weather and make it available to Claude as a tool. An action, such as setting a reminder for a customer, can be offered as another tool function in the same way.